Tomás writes a monthly engineering newsletter and wants to mention when a mailbox-searching sample from Anthropic's demos first appeared. He has seen it called by two names and isn't sure which date or version number to print.

The project is the email-agent demo in the anthropics/claude-agent-sdk-demos repository. Its version 1.0.0, dated 2025-08-01, was the initial release of what the project called the Email IMAP Search Script. IMAP is the protocol the script used for searching email. Tomás can therefore write that the Email IMAP Search Script was first released on 2025-08-01 as version 1.0.0 of the email-agent demo, keeping both names so that readers can match the folder in the repository to the script it shipped.